# Worked example: one Bundle Target from attach to detach

An administrator wants a Claude Tag Bundle to be usable across a whole Slack workspace, and later wants to remove it. The work uses the Bundle Targets endpoints of the Claude platform's beta organization API, found under `/v1/organizations/claude_tag/bundles/{bundle_id}/targets`. A Bundle Target stands for one attachment between a Bundle and a Slack channel or workspace. This example calls three of the four operations (Attach Bundle, Get Bundle Target and Detach Bundle) and leaves out the fourth, List Bundle Targets.

**First, the attach.** The workspace is already set up, which Attach Bundle requires of any channel or workspace. Attaching is never a way to set a channel up.

```
POST /v1/organizations/claude_tag/bundles/{bundle_id}/targets
```

Because the destination is a workspace, this one attachment makes the Bundle usable in the workspace and in each of its channels.

**Next, a lookup.** The administrator reads the Bundle Target back:

```
GET /v1/organizations/claude_tag/bundles/{bundle_id}/targets/{target_id}
```

The call returns that one Bundle Target. Had the administrator supplied a `target_id` from another Bundle, the answer would have been 404.

**Later, the detach.** Detach Bundle removes a Bundle from a Slack channel or workspace:

```
DELETE /v1/organizations/claude_tag/bundles/{bundle_id}/targets/{target_id}
```

**Afterward.** The same GET request that worked earlier now returns 404, since the Bundle Target was detached. Sending the DELETE request a second time returns 404 as well.